A finance student practising stock research has written a single forecast plus two sentences on what might go better or worse. To see what a fuller treatment involves, he can turn to the quality checklist of the initiating-coverage skill, in the equity-research plugin of Anthropic's anthropics/financial-services repository. For an initiation report, it requires 1,500-2,000 words of scenario analysis, with a different demand for each case. The bull case, the optimistic outcome, needs specific parameters and catalysts. The base case needs a detailed rationale. The bear case, the pessimistic outcome, needs specific triggers. Each scenario also needs a probability assessment. His two sentences would become a developed bull and bear case, his forecast would need its reasoning written out, and all three would get a probability.